`claude-mythos-5` is the model ID of Claude Mythos 5 on four platforms: the Claude API, Microsoft Foundry, Claude Models on Google Cloud (Google managed), and Claude Models on Google Cloud (Anthropic managed). Amazon Bedrock is the exception and identifies Claude Mythos 5 as `anthropic.claude-mythos-5`. The model is available only to organizations verified through Anthropic's verification programs.